`agent.tools` is the replacement tool list in a request to Update Session (`POST /v1/sessions/{session_id}`), the beta Managed Agents endpoint of the Claude API. The array sent becomes the session's complete tool list, an empty array clears the list, and omitting the field preserves it. Each entry is a `BetaManagedAgentsAgentToolset20260401Params`, a `BetaManagedAgentsMCPToolsetParams` or a `BetaManagedAgentsCustomToolParams`. The session must have been created from an agent or deployment reference and must not be running. This body clears the tools:

```json
{"agent": {"tools": []}}
```